**Isn't comparing this month's cloud spend to last month's good enough when I ask Claude Cowork for anomalies?**

One month makes a poor comparison because a single month is noise, whereas three months gives you a baseline. When prompting Claude Cowork for cloud cost anomalies, state that baseline explicitly, for instance "the trailing three-month average by service and tag:team." Pair it with a threshold such as "more than 20% over" trend. The threshold is what cuts a wall of numbers down to a short list worth reading. Both appear in the prompt Claude Academy suggests for this workflow, and they are two of the reasons it works well.